**`organization_id` for reading a child organization**

The `organization_id` query parameter of List Plugin Installation Settings (`GET /v1/organizations/plugins/{plugin_id}/installation_settings`, Claude API Plugins API, Claude Enterprise only) selects a child organization to read in place of the one the key was created in. This use is for a `read:org_audit` or `read:compliance_org_data` key created for all of a parent organization's linked organizations. The value is the child's UUID or its `org_`-prefixed ID, and anything else returns a 400. A 404 results if the organization is not a child of the key's parent or the Plugins API is not available there.